The Zoho CRM connector links Claude to Zoho CRM, the cloud sales and customer platform. According to its Claude marketplace listing, the connector gives Claude secure access to the user's CRM. With that access, the user can read, update, and configure the CRM through plain-language conversation with Claude instead of navigating screens and menus.